Only the happy path exists in a freight broker's carrier-vetting assistant. After a refusal it sends a fallback credit retry to the Claude API, which is a retry that uses a credit token, and the code assumes that the token is always accepted. The assistant also relies on server tools, the tools that run on the API's side. A tester asks what happens if the token is turned down, and the answer is an unhandled error.

The API can reject a credit token, so the assistant needs a recovery path for that outcome. Claude Platform supplies a model for one in "Recovering from a rejected fallback credit retry". After the rejection, the example steps down through simpler retries, and it avoids running server tools twice while doing so. The broker's developer can add that step-down branch where the error currently escapes, keeping the same safeguard for server tools.